Matching more than one actor, organization, or activity type in a single Compliance API query means sending the same parameter again for every value. With cURL, `-G` and one `--data-urlencode` flag per value accomplish this:

```bash
curl --fail-with-body -sS -G \
  "https://api.anthropic.com/v1/compliance/activities" \
  --data-urlencode "activity_types[]=claude_file_uploaded" \
  --data-urlencode "activity_types[]=claude_chat_created" \
  --data-urlencode "created_at.gte=2026-04-01T00:00:00Z" \
  -H "x-api-key: $ANTHROPIC_COMPLIANCE_ACCESS_KEY" \
  -H "anthropic-version: 2026-10-21"
```

Here the activity type appears twice. Anthropic's Activity Feed uses this array-bracket syntax for its repeatable filters, which also include `actor_ids[]=...` and `organization_ids[]=...`.